**Historical Multiple Check and Peer Comparison**

The Historical Multiple Check and the Peer Comparison are the first two sanity checks in Task 3 (Valuation Analysis) of the initiating-coverage skill in anthropics/financial-services. The first asks whether the implied multiple is in line with the company's historical trading range, and if it is not, the analysis must explain why. The second asks whether a premium or discount versus peers is justified by fundamentals, and it names three things to check: growth, margins and market position.